Ana maintains internal tooling at an architecture firm and is writing a glossary for colleagues who run agent sessions on company hardware. She needs the proper name for the thing that comes back when a worker asks the queue for something to do.

The Claude API's beta Poll for Work endpoint, `GET /v1/environments/{environment_id}/work/poll`, returns a `BetaSelfHostedWork` object. This is a work resource, and it stands for one unit of work in a self-hosted environment. The environment worker polls for such work so that it can execute it in a self-hosted sandbox.

Her glossary entry should add that colleagues do not need to request this object themselves. The pre-built environment worker supplied in the SDKs and CLI calls the endpoint automatically.